Refunds and cancellations are examples of the highly sensitive support use cases where one company considers accuracy crucial. For that work, the company's co-founder and CEO judged that Claude Sonnet gives the best accuracy. The executive is Chyngyz Dzhumanazarov, whose statement Anthropic includes among the testimonials from customer experience teams on its customer support solutions page.